**`YUVtoRGB` in the Zoom plugin's raw video guide**

`YUVtoRGB` is the example function in the Zoom plugin's Windows raw video capture guide that turns one YUV pixel into red, green and blue values using integer math only. It offsets the inputs (16 from Y, 128 from U and from V), applies fixed integer coefficients, shifts right by 8 bits, and clamps every channel to the range 0 to 255.

```cpp
void YUVtoRGB(unsigned char y, unsigned char u, unsigned char v,
              unsigned char& r, unsigned char& g, unsigned char& b) {
    int c = y - 16;
    int d = u - 128;
    int e = v - 128;

    int red   = (298 * c + 409 * e + 128) >> 8;
    int green = (298 * c - 100 * d - 208 * e + 128) >> 8;
    int blue  = (298 * c + 516 * d + 128) >> 8;

    // Clamp to [0, 255]
    r = (red < 0) ? 0 : (red > 255) ? 255 : red;
    g = (green < 0) ? 0 : (green > 255) ? 255 : green;
    b = (blue < 0) ? 0 : (blue > 255) ? 255 : blue;
}
```